**Decision guide: Claude.ai or Claude Code for a performance problem**

Anthropic's article "Optimize code performance quickly", dated October 6, 2025, describes two ways to bring Claude into performance work. Claude.ai is a web interface that runs in any browser with no setup. Claude Code is an agentic terminal coding tool that integrates with a development environment. The article's advice can be arranged as a series of questions.

*Is the nature of the problem still unknown?* Begin with Claude.ai. The article advises using it to determine quickly whether an issue is algorithmic, structural, or configuration-related, and to do so before setting up complex profiling environments.

*Is a single slow function the suspect?* Paste it into Claude.ai. This is the article's route to immediate performance analysis, and it returns a complexity analysis together with optimization recommendations.

*Does the problem reach beyond one function?* The article recommends Claude Code in three situations: the performance issue spans multiple files, it requires coordinated changes across services, or it needs automated testing to verify that the improvements worked.

*Will the fix touch database schemas, API contracts, or caching layers?* For optimizations of this kind, the article calls Claude Code's terminal integration essential.

When the answers point to Claude Code, which is the article's route to comprehensive optimization, install it with npm:

```
npm install -g @anthropic-ai/claude-code
```

Then launch it inside the project:

```
claude
```